**Our sales reps live in the CRM all day. Am I right that the Zoom plugin for Claude describes a way to let them make and take Zoom Phone calls from inside it?**

Yes. The first of the Zoom Phone scenarios in the partner-built Zoom plugin, found in Anthropic's knowledge-work-plugins repository, is the Smart Embed CRM softphone. It puts Zoom Phone's Smart Embed in a sidebar of the CRM, and reps use that sidebar both to place calls and to receive them. The pattern has a second half as well: after a call, its outcome is logged back into the CRM records.